**Telling readers that a legal summary came from AI**

Readers of contract summaries from a Claude API application should learn that the text is AI-generated and that it should be reviewed by legal professionals. A mistake in a summary has legal implications, and both the organization that runs the application and its clients could face liability because of it. Teams that deploy legal summarization to production are advised to understand those implications and to communicate the AI origin and the need for review through disclaimers or legal notices.